The client-intake skill of the legal-clinic plugin, in Anthropic's anthropics/claude-for-legal repository, calls intake "one of the biggest bottlenecks in clinics." By its account, a law student might spend 45 minutes on the interview, another hour on the write-up and further time spotting the issues, while the waitlist keeps growing. The skill responds by structuring the conversation, producing the write-up, spotting issues across practice areas and flagging conflicts. Its stated aim is that the student's time "goes to analysis, not transcription."